**Long contract negotiations fill up sooner than the counter says**

A freelancer-facing app lets users rehearse rate negotiations with Claude over dozens of exchanges. Its home-made meter adds up only the visible messages, and it keeps reporting more free space than conversations really have.

The meter ignores thinking. When Claude uses thinking on the Claude API, that thinking counts against the context window under documented rules. A second factor is that thinking arrives in thinking blocks, and which earlier blocks are kept differs from one Claude model to another. One formula may therefore not fit every model. To fix the meter, the developer should find which earlier thinking blocks the app's model keeps and how thinking is counted, both covered under Thinking context and caching in the Claude Platform reference, and repeat that check whenever the model changes.